A ticketing startup wants to replace the credential that connects its cluster to Anthropic. It runs a Claude Platform MCP tunnel (research preview) through the Anthropic Helm chart with programmatic access, where the setup component fetches the tunnel token itself. A plain `helm upgrade` left the token unchanged.

The setup component only re-runs on upgrades when forced. Rotation therefore takes two actions: increment `tunnel.tokenVersion` in `values.yaml`, and upgrade with `--set setup.force=true`.

```bash
helm upgrade mcp-tunnel \
  oci://us-docker.pkg.dev/anthropic-public-registry/charts/mcp-tunnel \
  --version 2.1.0 \
  -n mcp-tunnel \
  -f values.yaml \
  --set setup.force=true
```

The developer also goes looking for an API token to revoke afterwards and finds none. The setup component authenticates with Workload Identity Federation, so no such token exists in this mode.